Three values, `meeting_id`, `join_url` and `start_url`, mark the end of the provisioning flow described in "User and Meeting Creation Chain", a guide in the Zoom plugin for Claude (anthropics/knowledge-work-plugins). They are returned in the last step, once the new Zoom user has been created and has become active. The request that schedules the meeting for that user and produces them is `POST /users/{userId}/meetings`.